**Tracking missing evidence**

Missing evidence in an investigation is written down with answers to four questions: what should exist, which entry or account pointed to it, where it can be obtained, and how urgent it is on a high, medium or low scale. An auto-incremented ID and an open status complete the record.

```yaml
- gap_id: [auto-increment]
  description: "[what document/source should exist but hasn't been found]"
  identified_from: "[which log entry or account raised this]"
  source_to_obtain: "[where to get it]"
  priority: [high / medium / low]
  status: open
```

The format is the evidentiary gap entry defined by the internal-investigation skill, in the employment-legal plugin of Anthropic's claude-for-legal repository.